An IT coordinator at a US K-12 district has been asked to review an AI tool before teachers get it. He wants to know how staff would log in, whether access can differ by role, and what agreement comes with it.

Claude for Teachers, which Anthropic offers to US K-12 schools and districts as a free Enterprise offering for qualifying organizations, includes four features for him to review. They are single sign-on, role-based access control, domain capture, and a K-12 data processing agreement. Single sign-on speaks to his question about logins, role-based access control to his question about roles, and the K-12 data processing agreement to his question about the agreement. These features come with the Enterprise offering through which a school or district brings Claude for Teachers to every teacher.